**Q: New to this. Where do I generate the GitLab token that Claude Tag asks for, and how do I know I copied the right thing?**

The place depends on the kind of account you made for Claude. With a GitLab.com service account, create the personal access token from the group's service account settings or through the API. With a regular user acting as a bot, sign in as that user and create the token from its profile. To check what you copied, look at the beginning: the token starts with `glpat-`. GitLab shows it only at creation, so save it at that moment.